A developer building a kiosk-testing agent for a cinema chain has raw screen captures in memory. She is unsure what format to return when Claude asks to see the display.

The computer use toolset on the Claude API (`computer_toolset_20260801`) expects her to answer the `screenshot` member with an image block inside the `tool_result` content. The screenshot should be PNG or JPEG, encoded as base64. In Python, where `png_base64` holds her encoded capture, the content list looks like this:

```python
content = [
    {
        "type": "image",
        "source": {
            "type": "base64",
            "media_type": "image/png",
            "data": png_base64,
        },
    }
]
```

When captures are large, compressing them is worth considering, because it can improve performance. She should also include relevant metadata with the screenshot, such as a timestamp or the state of the display.